**`oidc.groups_jsonpath` and `CLAUDE_GATEWAY_IDP_CONNECT_BY_HOSTNAME`**

`oidc.groups_jsonpath` is a Claude apps gateway setting that Claude Code 2.1.331 (November 23, 2026) added. It reads groups from the matching entries of a list of objects, using a small subset of JSONPath (RFC 9535) rather than the whole language.

`CLAUDE_GATEWAY_IDP_CONNECT_BY_HOSTNAME=1` arrived for gateways in the same version. When `oidc.use_proxy: true` is set, it makes sign-in requests hand the proxy the hostname of an `https` identity provider (IdP), even with `NO_PROXY` set.